**Q: My Claude Code skill ships with `scripts/helper.py`, but the relative path breaks whenever I work from a different folder. How do I point at the skill's own files?**

Build the path from `${CLAUDE_SKILL_DIR}`. Claude Code expands it to the directory that contains the skill's `SKILL.md`, so bash injection commands in the skill can reach bundled scripts and files no matter what the current working directory is:

```text
${CLAUDE_SKILL_DIR}/scripts/helper.py
```

For a skill installed at `~/.claude/skills/render-chart/`, the variable expands to that directory.

Plugin skills need one caution. There, `${CLAUDE_SKILL_DIR}` is the skill's own subdirectory inside the plugin, such as `my-plugin/skills/review/`, and not the plugin root. Files elsewhere in the plugin are reached through `${CLAUDE_PLUGIN_ROOT}`, the plugin's installation directory.